The Anthropic Software Directory Terms impose an ongoing duty after acceptance. If Anthropic elects to include Software (an MCP server, Skill folder, plugin, app, or other software, container, or data) in one or more of its directories, repositories, surfaces, or similar offerings, called Directories, the submitter agrees to continue implementing and maintaining quality and security standards consistent with Anthropic's Software Directory Policy as it is updated. Failure to maintain these standards may result in removal from some or all Directories.